Luis builds release pipelines for a game studio. He wants an automated job to apply the studio's Anthropic configuration using an identity token rather than an API key, and he is looking for the settings that make this work.

The Anthropic Terraform provider supports workload identity federation through three environment variables: `ANTHROPIC_FEDERATION_RULE_ID`, `ANTHROPIC_ORGANIZATION_ID`, and `ANTHROPIC_IDENTITY_TOKEN_FILE`. With the default `platform`, they rank fifth in the credential order. They come after credentials in the provider block, `ANTHROPIC_API_KEY`, `ANTHROPIC_AUTH_TOKEN`, and the profile named by `ANTHROPIC_PROFILE`, and they come before the `ant` CLI's active profile.

Luis's job is a CI job, though, and for that case the provider's docs give different advice: "In CI, use a federation profile instead of these variables." He therefore sets up a federation profile for the pipeline and leaves the three variables unset.